A procurement lead at a small logistics firm has started letting software agents pay outside vendors on their own. She wants something that can look at a payment before it goes out and check the evidence once it has happened, and she wants it to be independent of the vendor.

OnChainDiligence is listed in the Claude marketplace on claude.com for this purpose. Its listing describes it as "independent evidence and reconciliation infrastructure for autonomous-agent payments," meaning payments made by agents acting on their own. The listing's summary covers both moments she cares about: "Inspect autonomous payments before execution and independently verify evidence afterward."

To get it, she opens the OnChainDiligence page at claude.com/marketplace/plugins/onchaindiligence and chooses the "Add to Claude" option, which opens in a new tab.